A reply written by a server-side fallback model reaches your application but is not stored in the thread. The reason is that a message thread, the short-lived server-side conversation in the Claude Messages API beta (header `message-threads-2026-08-12`), sticks to a single model. The conversation moves forward through a fresh `"thread": {"type": "create"}` request: all earlier messages, the fallback reply, and the next message, still sent with the server-side fallback beta header. With the SDK thread helper this happens automatically. In your own loop, recognize the case by a `fallback_message` entry in `usage.iterations`.